# True or false: five beliefs about Anthropic SDK tracing dependencies in Rust and Java

The Anthropic SDK can emit OpenTelemetry spans (records of single operations) for an application's Claude calls. Test these beliefs about the install step.

**"In Rust, the crate name is all that `cargo add` needs."** False. The command for tracing also names a Cargo feature, an optional capability of a crate:

```bash
cargo add anthropic --features opentelemetry-0_33
```

**"The `0_33` in the feature name is only a label."** False. The OpenTelemetry crates' version has to match it. A Rust application that doesn't use the OpenTelemetry SDK yet runs:

```bash
cargo add opentelemetry@0.33 opentelemetry_sdk@0.33 opentelemetry-stdout@0.33
```

**"A Java build that already declares the Anthropic SDK needs no edit."** True only when the declared version is 3.27.0 or later. An older declaration should be updated. In Maven:

```xml
<dependency>
    <groupId>com.anthropic</groupId>
    <artifactId>anthropic-java</artifactId>
    <version>3.27.0</version>
</dependency>
```

The Gradle form is `implementation("com.anthropic:anthropic-java:3.27.0")`.

**"Java's OpenTelemetry dependencies use 3.27.0 as well."** False. That number belongs to `anthropic-java`. Both `io.opentelemetry:opentelemetry-sdk` and `io.opentelemetry:opentelemetry-exporter-logging` are added at their latest version on Maven Central.

**"Those two Java dependencies are conditional."** True. They are for an application that isn't using the OpenTelemetry SDK yet, and they supply that SDK with a console exporter for printing spans.